**Q: Before it gets into individual clauses, what does the ip-legal clause review try to figure out about the deal?**

Step 1 of the `ip-clause-review` workflow in anthropics/claude-for-legal is called Orient. It has Claude read the whole agreement once, fast, and establish five things:

1. What kind of agreement it is.
2. Which side the company is on for IP.
3. Who the counterparty is and how sophisticated: individual, startup or BigCo.
4. Whether consideration flows for the IP specifically: salary, fee, royalty, upfront payment, equity or none.
5. The governing law and venue, and whether the team's practice profile (its CLAUDE.md file) flags that jurisdiction as escalate/never.